`bid_decision_state: draft` on a claude-for-manufacturing intake form means Gate 2, the estimator confirming bid/no-bid at step 5 of the RFQ-to-quote chain, has not been passed. Under the intake form contract, `quote-build` then quotes only if the estimator says to in the run, and it records on the quote that it proceeded on an unconfirmed recommendation. A related field, `bid_decision_reset`, signals when set that an earlier confirmation lapsed; the form is then treated as `draft` and what changed is named.

```yaml
bid_decision_state: draft
bid_decision_reset: null
```